**The thinking-token-count beta**

The thinking-token-count beta provides estimated token figures in thinking block deltas, the incremental pieces of a thinking block delivered while a response streams. The Anthropic Python SDK added support for it in version 0.104.0, released on 2026-05-21. The figures are estimates, and they apply when streaming.